`lines_of_code`, `commit_count`, and `pull_request_count` are fields in `claude_code_metrics.core_metrics`, part of user activity in the Claude Enterprise Analytics API. `lines_of_code` covers lines added and removed. In an organization that uses customer-managed encryption keys, the first two fields can be zero, and `pull_request_count` can fall below the true number of pull requests. Anthropic withholds some details of Claude Code and Cowork use from usage analytics for these organizations in order to protect their data. Don't rely on the three fields to gauge Claude Code use there.